A program manager at a manufacturer hears that engineering will start keeping specs and plans as markdown files, and worries that the tracking tools her other teams rely on will be thrown out. Anthropic's AI-native SDLC playbook says the AI-native process has to fit around what exists. Work items may be in Jira, requirements in a tool with regulatory traceability built in, designs in Figma, and change approvals with a change board. Those systems are hard to displace because auditors and regulators already accept them and other teams depend on them.

The playbook's advice is to name one system as the source of truth for every artifact the process produces, with everything else holding a copy or a link to the original. The choice can differ per artifact, so she can decide separately for requirements, designs and work items.